**Mapping Claude for Government user events to people in your directory**

A security team that forwards Claude for Government audit events to a SIEM usually wants each record tied to a known person. No separate lookup is needed for events whose type begins with `user.`, such as `user.created` or `user.deactivated`, because the Compliance API puts the affected user's identity at the top level of each one. The email address, recorded as of the time of the event, is in `user_email`. The Claude for Government ID, which starts with `usr_` just like `actor.user_id`, is in `user_id`.